The `error_code` field, at the path `error.details.error_code` in the response body, is what to check when the Claude Platform Admin API refuses a request for customer-owned storage, the Enterprise Frontier Safeguards (beta) option that keeps Sealed Safety Data in your own bucket. If you set up Google Cloud Storage with the `ant` CLI, the field is visible in the command's output, because the CLI prints the whole response body of a refused request.